# Worked example: live notes for meetings and webinars with Zoom RTMS

Suppose a team wants an app that writes notes during Zoom meetings and webinars and shows them in the Zoom client. It uses Zoom Realtime Media Streams (RTMS), which sends live media to a backend, and follows the guidance in the Zoom plugin's `zoom-rtms` skill.

**App type.** Meetings and webinars both use a General App for RTMS, so the team is dealing with a single app type.

**Events.** A meeting stream is announced by the webhook event `meeting.rtms_started` and ended by `meeting.rtms_stopped`. For webinars the pair is `webinar.rtms_started` and `webinar.rtms_stopped`.

**Identifier.** The meeting payload carries `meeting_uuid`. The webinar payload uses that same field, `meeting_uuid`, so the backend reads one field name in both cases.

**Media.** Transcripts arrive as JSON text, and meeting notes are one of their listed uses, along with search and compliance. Chat is also JSON text and suits archiving and sentiment analysis, so the team could keep it alongside the notes. If the team wanted to run its own transcription, it would take the audio stream, available as PCM (L16), G.711, G.722 or Opus and also suited to voice analysis and recording.

**Display.** To show the notes, the team adopts the common optional architecture. It adds a Zoom App SDK frontend for in-client UI and controls, then streams the backend's output to it via WebSocket, although SSE, gRPC or queue workers could fill that role. RTMS carries the media and data, and the Zoom App handles presentation and user interaction.